**Reviewing a colleague's Keycloak client: `roles` and `web-origins` are still attached. Harmless?**

*The client is for our self-hosted Claude Managed Agents deployment's workload authorization grants, and he says he cleaned the list.*

Both have to go. When this client is created, every entry on its **Client scopes** tab is removed except `basic`. The list has a second page, and `roles` and `web-origins` sit there, so check whether he stopped after the first page.

Also open the client's dedicated scope and confirm that **Full scope allowed** is off. Only after this cleanup do you add the client scopes for the MCP server's own scopes, each as optional. In the operator's scope test, the added scope is `roles`, and the result must be `invalid_scope`.